**A trailing ` *` and the bare command**

A `*` at the end of a Claude Code Bash permission rule, with a space before it, matches the bare command as well as the command with arguments. `Bash(ls *)` matches `ls`, and `Bash(npm run *)` matches `npm run`. The exception concerns rules with more than one wildcard: the bare match holds only when the trailing `*` is the rule's sole wildcard.

```
Bash(* --help *)
matches:        npm --help x
doesn't match:  npm --help
```